**Q: What's the safe order of operations for renaming a custom tool called `ant__invoice_status`? We have a coordinator agent and live sessions on self-hosted Claude Managed Agents 0.17.0.**

The rename is required: in releases after 0.17.0, an agent with a custom tool whose name starts with `ant__` lost the ability to start sessions. Handle it like this:

1. Create a new agent version with the tool renamed, for example to `invoice_status`.
2. Point your coordinator and your clients to that new version.
3. Have clients handle both `ant__invoice_status` and `invoice_status` until existing sessions end.

After the existing sessions have ended, clients can drop the old name.